Effort, set on the Claude API through `output_config`, is the first thing to lower when thinking and tool calls dominate cost and your eval has headroom. If more savings are needed, drop a model tier and sweep effort levels again on the new model. Both moves are always a direct capability trade, so step down one notch at a time and check each step against the eval. A medium setting in Python SDK request parameters reads:

```python
"output_config": {"effort": "medium"},
```